**How close is bedrock-runtime to the Claude API for refusal retries?**

*We prototype on the Claude API and deploy on Amazon Bedrock (bedrock-runtime). I'm bracing for a long list of gaps in the fallback middleware's model support.*

The gap is a single model. Client-side fallback, the SDK middleware that sends a refused request on to the next model you list, is in beta on the Messages API for twelve models on the Claude API. Amazon Bedrock (bedrock-runtime) lists eleven of them and leaves out only Claude Mythos 5. What remains: Claude Fable 5.2, Fable 5.1, Fable 5, Mythos 5.2, Mythos 5.1, Opus 5.6, Opus 5.5, Opus 5, Sonnet 5.6, Sonnet 5.5, and Haiku 5.5. Unless your prototype runs on Claude Mythos 5, the model support carries over.